**What controls reasoning depth on Claude Fable 5.2?**

*I'm new to the Claude API. Is there a dial for how hard Claude Fable 5.2 thinks, and what happens if I never set it?*

The dial is the effort parameter. On Claude Fable 5.2 and Claude Mythos 5.2, adaptive thinking is always active, and effort governs how deep that thinking goes. Both models accept all five effort levels.

Leave it unset and your Messages API request runs at `high`, which is the default. Claude Fable 5.1 also supports all five levels and defaults to `high`, so code arriving from that model without an effort setting keeps the same level after the switch.